**Requested 500 activities from the Compliance API Activity Feed and got back 212. Safe to assume that's everything?**

No. On `GET https://api.anthropic.com/v1/compliance/activities`, `limit` caps the size of a response, but it doesn't promise a full one. A page can carry fewer than `limit` activities while more are still waiting behind it. Check the `has_more` field in that same response. If it is `true`, send another request with the response's `last_id` as `after_id`, which fetches the next, older page. Only `has_more` set to `false` tells you the listing is finished. A loop that compares the number of rows with `limit` can quit early and miss activities.